The Claude for Manufacturing plugin accepts any system a plant names, even when it is not one of the four supported connectors (Microsoft 365, Oracle NetSuite, Infor M3, Autodesk Fusion). SAP, SolidWorks, Limble or a homegrown MES, for example, is recorded by name and runs on exports from then on. Step 12 of the `onboarding` skill reports how such a system could be connected, and the `custom-connector` skill does the actual connecting later, when the plant chooses.